A freelance editor spent ten minutes explaining her style rules to Claude yesterday. In today's new chat she has to type them all again, and she wants to know which kinds of setup carry over.

Anthropic's guide "Skills explained" (March 5, 2026) compares persistence across five building blocks. A prompt, the instruction typed in chat, lasts for a single conversation, which explains her problem. A Skill, a folder of instructions Claude loads when relevant, persists across conversations. A Project, a workspace with its own knowledge base, persists within that project. Subagents, the specialized assistants available in Claude Code and the Claude Agent SDK, persist across sessions. MCP, the Model Context Protocol for external tools and data, is a continuous connection. The guide's advice for someone repeating the same prompt across conversations is to turn it into a Skill.